Unlinking is not part of the move from `org:billing_attribution` to `billing:attribution offline_access`. In Linked billing, a beta feature of Claude Platform OAuth, a customer on the deprecated scope stays linked while the app sends them through the same approval that they completed when they first linked. The app uses the customer's existing user profile for it. This step is called approving again, and it comes after the app has the new scopes turned on and has a default workspace.